What Claude Code is costing, and whether its results are worth the investment, are the two questions that teams running the tool at scale eventually face, according to an on-demand technical webinar on claude.com. One question concerns spend and the other concerns the return on that spend, and the session undertakes to show how each is answered. Its title names both halves: "How to control costs and show ROI for Claude Code on Google Cloud", where ROI means return on investment.